**OpenAPI's `nullable` and Claude structured outputs**

`nullable` is an OpenAPI keyword and isn't part of JSON Schema. When a schema copied from an OpenAPI spec is sent raw, as plain JSON, to structured outputs on Claude Platform, `nullable` should be removed beforehand, along with any other keyword that JSON Schema doesn't define. Structured outputs make Claude's response follow the schema passed in `output_config.format`.